The claude-api skill was first introduced in Claude Code in March, according to Anthropic's article announcing its wider availability. Claude Code therefore had it before CodeRabbit, JetBrains, Resolve AI, and Warp bundled it. The skill captures details that make Claude API code work well, and the later bundling placed it in more of the tools developers already use.